`plant_setup.py find` gives skills in the Claude for Manufacturing plugin the `rates_path`, which is where the `## Plant rates` block is found. A confirmed rate is looked up in that block. For an older profile, the place to look is the profile's own `### Commercial rates` section. A skill prices on a confirmed rate with no label and cites it as "plant profile, confirmed by <name> on <date>".